**Troubleshooting: working with Claude Platform from a terminal**

These entries concern the Anthropic CLI, whose command is `ant`.

**"I assumed a Claude API resource could only be handled from SDK code."**
Look for its subcommand. The `ant` CLI exposes every API resource that way.

**"I need to allow or deny a tool call in a Managed Agents session."**
Use the interactive session viewer:

```
ant beta:sessions connect
```

The viewer has keybindings and shows a prompt in which a tool call is allowed or denied.

**"I started the viewer with `--web` and have questions about its address."**
The `--web` flag of `ant beta:sessions connect` provides a local viewer. That viewer is governed by its own URL and lifetime rules, so consult those rules for how the address works and how long it lasts.

**"A flag I guessed for `ant apply` may not exist."**
Compare it with the command's flags: `--dry-run`, `--yes`, `--force`, `--prune`, `--upgrade` and `--lock-file`.

**"I wonder how `ant apply` knows what a file describes."**
It infers each file's kind, and files are laid out per resource kind. Files can point to one another through path references. The name `claude-lock.json` belongs to this command as well, and a CI setup is documented for running it in a pipeline.

**"I am unsure which credentials are possible."**
Claude Platform has three credential options. One is an API key, another is an interactive OAuth login, and the third is Workload Identity Federation (WIF).